**Worked Example: A Designer With Repetitive Layer Naming**

A designer who works in the Affinity by Canva desktop app names layers by hand in every project and wants to know whether the Affinity MCP server, which connects Claude to that app, fits the job.

**Does the task match?** It does. The server's Claude marketplace listing gives naming layers as an example of a repetitive task it automates, alongside batch image edits.

**How is the server turned on?** The designer opens Affinity by Canva and goes to Settings, which holds the MCP Server configuration options. Authentication runs through the desktop app itself, and Canva manages it when the designer is logged into that app.

**Can the workflow be kept?** Another listed capability covers this: favourite workflows can be saved as reusable scripts in Affinity's Scripting panel. The server has four script tools, named `execute_script`, `list_library_scripts`, `read_library_script` and `save_script_to_library`. It also has two rendering tools, `render_spread` and `render_selection`.

**What if something more tailored is wanted?** The remaining key capability is building new tools and workflows with custom dialogs directly in Affinity, so the designer is not limited to automating a task that already exists.

The layer-naming case therefore touches two of the three listed capabilities directly, automation and saved scripts, and leaves custom tools with dialogs as a further option.